**Allowed link URIs for Claude directory connectors**

Some connectors (MCP servers that give Claude tools and data) send people out of the conversation. They do this with the `ui/open-link` capability, which opens a URL in the user's browser or in a native app. Before a web link opens, Claude normally shows an **Open external link** confirmation prompt. An author submitting to the Connectors Directory can declare the link targets the server will request, and Claude skips the prompt for those destinations. This declaration is the allowed link URIs list.

The list is optional, and it does not block anything. A link to an undeclared web destination still opens after the user confirms. A connector submitted without any list prompts the user every time it opens a web link.

Entries come in two forms.

*HTTPS origin.* An entry such as `https://example.com` is matched on scheme and hostname alone. Claude ignores paths, ports and query strings, so one entry covers every page on that host. A subdomain counts as a different hostname and is never implied: `https://app.example.com` and `https://docs.example.com` each need an entry of their own.

*Custom URI scheme.* An entry such as `myapp:` covers deep links into a native app that the submitter owns. Matching looks at the scheme and nothing after it. Claude Desktop doesn't open these links.

One rule applies to both forms: the submitting organization must own every origin and every scheme on the list. Third-party domains are not allowed, and neither are schemes registered to apps that someone else publishes. Entries the organization doesn't own are removed during review.